**We're new to Claude for Manufacturing and honestly don't have all our time details ready. We haven't settled what counts as planned production time, and I don't know the shifts at our second plant. Can we still get through setup?**

Yes. The plugin's `onboarding` skill has a rule that setup never blocks, and its time-configuration reference lists three items as deferrable:

- an untested offset, meaning the declared timezones have not been checked against an event recorded in two systems
- a missing planned-production-time definition
- a second site's shift pattern

Each one goes on the gaps list, the record of what is still missing, with the affected skills named. Both of your open questions are on that list, so onboarding can finish without them.